Errors that show up while connecting a Claude Console organization to a Max, Ultra, or Team plan call for a wait: the recommended response is another attempt a few hours later. It is also recommended to use one email address for both claude.ai and the Console sign-in. This advice concerns the "Link organization" step on claude.ai, through which monthly API credits are claimed.